A market researcher on a typical afternoon has a dozen competitor websites open in Google Chrome and keeps copying text from them into a conversation with Claude. She wonders whether Claude could move between those tabs and read the pages itself.

Control Chrome, an extension listed in the Claude plugin marketplace, is made for this. Its listing describes it as a way to "Control Google Chrome browser tabs, windows, and navigation." Once it is added, Claude can interact with the Chrome browser in four areas: tab management, navigation, page content reading and browser automation. Her problem falls under two of them, since moving between sites is tab management and pulling in their text is page content reading.

To get it, she opens the listing at https://claude.com/marketplace/plugins/control-chrome and selects "Add to Claude."